After a company reorganizes how purchase orders are approved, a process owner asks whether the approval step still sits where it can catch a serious error. The audit-support skill in Anthropic's finance plugin calls this a question of design effectiveness: is the control properly designed to prevent or detect a material misstatement in the relevant assertion? For SOX 404 testing, the skill says design is evaluated through walkthroughs, which trace a transaction end-to-end through the process. The evaluator confirms that the control is placed at the right point in the process and that it addresses the identified risk. This evaluation is performed at least annually, or when processes change, so the reorganization itself calls for a new walkthrough of a purchase order. Whether the control actually ran as designed is a separate question, called operating effectiveness.